**Export controls in Claude Code artifacts**

An export control is a button on a Claude Code artifact (a live, interactive page that Claude Code publishes to claude.ai) that produces text you can paste into the terminal. With one, the page works as a lightweight editor for a decision, and the result goes back to Claude in the session instead of staying on the page. Artifacts are available on Pro, Max, Ultra, Team, and Enterprise plans.

```text
Make a triage board artifact with each open issue as a draggable card across Now, Next, Later, and Cut columns. Add a "Copy as prompt" button that gives me the final ordering to paste back here.
```